A fallback model is the model that takes over a Claude API request after a safety classifier refuses it on the first model. It receives the same request, but it usually can't read the first model's thinking, meaning the earlier reasoning that model produced. Fallback code should therefore not assume that this reasoning is available to the model that ends up answering.